Network and hardware events in the Zoom Video SDK for Windows are spread over nine methods of the C++ callback interface `IZoomVideoSDKDelegate`, as the partner-built Zoom plugin in Anthropic's knowledge-work-plugins repository records. Network matters go to `onUserVideoNetworkStatusChanged`, `onProxyDetectComplete()`, `onProxySettingNotification` and `onSSLCertVerifiedFailNotification`. On the device side, a changed camera list maps to `onCameraListChanged()`, a changed audio selection to `onSelectedAudioDeviceChanged()`, mic test status to `onTestMicStatusChanged`, audio device status to `onAudioDeviceStatusChanged`, and volume levels to `onMicSpeakerVolumeChanged`.

```cpp
virtual void onProxyDetectComplete() = 0;
virtual void onCameraListChanged() = 0;
virtual void onSelectedAudioDeviceChanged() = 0;
virtual void onMicSpeakerVolumeChanged(unsigned int micVolume,
                                      unsigned int speakerVolume) = 0;
```